**Can you remove Anthropic's access first when retiring an S3 bucket?**

No. If your team wants an Amazon S3 bucket out of Enterprise Frontier Safeguards (EFS, in beta), cutting Anthropic's access is step four of four. With the Admin API, begin by detaching the bucket from each workspace. Next, leave the bucket in place during its draining period. The third step deletes the External Storage, the record that Anthropic keeps for your bucket, and access removal follows it. Together these steps are the procedure for stopping use of customer-owned storage.